**Ctrl+X in Claude Code's agent view**

Ctrl+X in agent view, the Claude Code view that lists sessions as rows, changed in version 2.1.208. It now deletes renamed-branch worktrees, where a worktree is a separate git checkout of a repository. It never destroys unpushed commits, and when a worktree is kept, the session row is kept too. The same change made reused worktree names reset to the current base.